**Worked example: one drift figure in a prep doc**

Suppose an advisor runs the pre-meeting skill of Anthropic's Claude for Financial Advisors plugin for a household, and the run yields an allocation drift figure from values that came back with citations.

*Finding a reference.* The skill lets no risk, scenario, drift, allocation or concentration figure appear bare. Claude pairs this one with the household's own reference: its IPS (investment policy statement) band, its assigned model's risk profile, or a stated tolerance already pulled from meeting notes. Assume an IPS band is on file. The doc then says the drift is within or outside that band, and does not call it good or bad. Had none of the three existed, the figure would stay, accompanied by "no stated reference on file".

*Keeping the citations.* Each citation remains beside the figure it came with, or in a numbered note under the table that the figure points to, so a reviewer can check it against the originating system. It is never shifted to another figure or dropped.

*Recording provenance.* The Data Note names the reference once, in the form that every figure carrying one reuses. It also lists the sources with their as-of dates, the total the figures are computed on, and the positions that total excludes. The saved portfolio behind the analytics and the research read's Sources lines appear only if those steps ran. A fee-basis line appears only when the doc includes a read carrying the analytics platform's own advisory-fee assumption.

*Summarizing.* If the drift belongs in the Executive Summary, it is framed the same way there. That summary runs two or three sentences on where the household stands and what the meeting will likely turn on, passes no judgment on whether the portfolio suits the household, and also opens the chat reply.